**Q: All my tools finish quickly. If a client negotiates the MCP Tasks extension, is my server obliged to return tasks?**

No. Under the Model Context Protocol Tasks extension (SEP-2663, created 2026-04-27), a server that always returns the standard `CallToolResult` and never elects to create a task remains fully spec-compliant. Whether to create a task, meaning an asynchronous handle that the client polls for the eventual result, is the server's decision on each request.

The obligation falls on the client. One that has negotiated `io.modelcontextprotocol/tasks` MUST handle both result shapes for any augmented request: the standard result and the task result, which is marked with `resultType: "task"`.